# Briefing: Identity Through a Proxy and the Unexpected 403

**Subject.** Guidance on permission failures from the deploy-rollout triage reference in Anthropic's On-Call Kit, the reference implementation at anthropics/oncall-kit for putting Claude in an incident channel.

**The problem.** A call that appears to have the right permissions is rejected with a 403. A principal is the identity under which a request is authorized, and the one a team configured may differ from the one the receiver sees. When the caller authenticates through a forwarding proxy, the receiver sees the proxy's service identity instead of the originator's, so a grant that lists only the originator doesn't cover the call.

**The question to ask.** The reference tells responders to ask "what principal actually arrives?" and never "what did I configure?" Across a proxy chain, identity is whatever the receiver's log says it is.

**The worked case.** In the kit's fictional incident INC-142, a deploy system's webhook calls reached the receiver all along and were refused. The receiver's auth config named the deploy system's service account, but the proxy's identity had never been granted access.

**The fix and its scope.** The remedy was a grant for the proxy's identity, deliberately restricted to the one webhook path. The reference is explicit that this narrowness is a security decision rather than a convenience.

**A related rule on misleading errors.** Among the rules the reference extracts for this incident class is that enforcement layers fail closed and enrichment layers fail open. The fail-closed kind produces the most misleading errors in the chain, and the responder's job is to name the dependency that degraded.